**Q: My app uses Django and Stripe, and I'd like Claude Code to work from current library docs. Does the Claude Code Setup plugin suggest anything for that?**

Its claude-automation-recommender skill recommends context7, an MCP (Model Context Protocol) server for projects built on popular libraries or SDKs. Both of yours appear among its triggers:

- Frontend frameworks: React, Vue, Angular
- Backend frameworks: Express, FastAPI, Django
- ORMs: Prisma, Drizzle
- Third-party APIs: Stripe, Twilio, SendGrid
- Cloud SDKs: AWS SDK, Google Cloud
- AI/ML libraries: LangChain, OpenAI SDK

The skill states the value this way: "Claude fetches live documentation instead of relying on training data, reducing hallucinated APIs and outdated patterns."